The run finished overnight, and a lab manager must send the cleaned-up alignments to one collaborator and the annotated variant files to another. She needs to know which folder holds what.

The Bio-Research plugin's reference shows the layout nf-core/sarek writes under `results/`:

```
results/
├── preprocessing/
│   └── recalibrated/           # Analysis-ready BAMs
│       └── *.recal.bam
├── variant_calling/
│   ├── haplotypecaller/        # Germline VCFs
│   ├── mutect2/                # Somatic VCFs (filtered)
│   └── strelka/
├── annotation/
│   └── snpeff/                 # Annotated VCFs
└── multiqc/
```

The first collaborator gets the `*.recal.bam` files from `preprocessing/recalibrated/`, and the second gets the VCFs in `annotation/snpeff/`. Germline calls sit in `variant_calling/haplotypecaller/`, filtered somatic calls in `variant_calling/mutect2/`, and the run also creates `variant_calling/strelka/` and `multiqc/`.